**Q: I haven't hooked up any of my business apps yet. My understanding is that a skill built with Anthropic's Small Business plugin still has to work for me. Is that so?**

It is. The plugin's skill authoring reference makes it a hard design requirement that every skill works with zero connectors, meaning no connected tools, because this audience has too much tool sprawl for anything else. The fallback is usually one of five routes: uploading a CSV or XLSX, pasting the text, forwarding the email, web research, or producing files for the owner to send manually.

A skill should state the fallback plainly rather than apologetically:

```
No connector for your carrier portal. Forward me the monthly statement email
and I'll do the rest — same output, one extra step for you.
```